Creating shares in Zoom Scheduler is mapped to the granular OAuth scope `scheduler:write:share` or `scheduler:write:share:admin`, with "share" in the singular. For a scheduling link of the single-use kind, the mapping is `scheduler:write:single_use_link` or `scheduler:write:single_use_link:admin`. In the Zoom plugin's `granular-scopes.md` file, the endpoints behind these scopes are named "Create shares" and "Single use link".